**Q: So I sent a pile of customer reviews through Claude's Message Batches API for classification, and now I'm wondering how I'll tell which answer belongs to which review. What's the trick in Python?**

Use `custom_id`, the label that you attach to each `Request` and that returns on its result. Building it from an index, as in `custom_id=f"classify-{i}"` while looping over `enumerate(items_to_classify)`, ties each ID to a review. When the batch has ended, store successful outputs in a dictionary under that ID:

```python
results = {}
for result in client.messages.batches.results(batch.id):
    if result.result.type == "succeeded":
        msg = result.result.message
        results[result.custom_id] = next((b.text for b in msg.content if b.type == "text"), "")
```

After this Anthropic Python SDK loop, `results["classify-0"]` holds the label for your first review, provided that request succeeded. The type check keeps errored, canceled and expired results out of the dictionary.